How often legal holds are refreshed and how often outside counsel (OC) status is checked are workflow settings, kept alongside matter workspaces and the portfolio log. Who leads a matter, who is on the in-house team, which outside counsel handles each matter type and how the escalation chain runs are people settings. The status of Slack, calendar, e-filing and document storage, with their fallbacks, are integrations settings. All three groups belong to the practice profile of Anthropic's litigation-legal plugin in the claude-for-legal GitHub repository.